**Permission rules and hooks in `.claude/settings.json` for project cloud threads**

A repository's `.claude/settings.json` can contain permission rules and hooks, but cloud threads in a Claude Code project don't apply the rules or run the hooks. For permissions, approve tool calls inside the thread, or run the thread as a Remote Control session, which runs it on your own machine. To use your hooks, run the thread as a Remote Control session. Projects are in public beta on Pro, Max, Ultra, Team, and Enterprise plans.